**How to block a prompt with a `UserPromptSubmit` hook (Claude Agent SDK, Python)**

`UserPromptSubmit` is a hook that runs before a prompt reaches Claude and can stop it there. Teams arriving from the OpenAI Agents SDK will find it the closest structural match to `@input_guardrail`.

**1. Write the callback.** Every hook type shares one async signature of three arguments. For this hook `tool_use_id` is `None`, and the prompt text is in `input_data["prompt"]`. An empty dict lets the prompt through.

```python
import re

async def has_dollar_amount_hook(input_data, tool_use_id, context):
    if re.search(r"\$\d+", input_data["prompt"]):
        return {}
    return {"decision": "block", "reason": "I need a dollar amount to process this."}
```

**2. Register it.** Wrap the callback in `HookMatcher` and leave out the `matcher` argument, because the hook fires on every prompt and has no tool name to filter on.

```python
from claude_agent_sdk import ClaudeAgentOptions, HookMatcher

hooked_options = ClaudeAgentOptions(
    model="claude-sonnet-5-5",
    hooks={"UserPromptSubmit": [HookMatcher(hooks=[has_dollar_amount_hook])]},
    setting_sources=[],
    permission_mode="default",
)
```

**3. Keep the last two fields.** From `claude-agent-sdk` 0.2 onward, leaving `setting_sources` and `permission_mode` unset pulls in your user and project Claude Code settings and hands the choice of permission mode to the CLI.

**4. Plan for an empty answer.** As of March 9, 2026, when the hook blocked a prompt, `ResultMessage.result` came back as an empty string, and the `reason` text was not surfaced to the caller.

This hook guards what the user sends. If the goal is to control what the agent does, such as which tool calls it may make, use a `PreToolUse` hook instead.